**Q: From the compliance event alone, how can I judge how broad a new agent proxy rule is, and whether it attaches credentials?**

Three fields on the Compliance API's `ccr_agent_proxy_rule_created` activity (`GET /v1/compliance/activities`) help. An agent proxy rule decides what happens to a session's matching outbound requests.

- `has_condition` is a boolean showing whether a custom condition expression narrows matching further, beyond host name patterns, ports, methods and paths.
- `path_pattern_count` is the number of request path patterns, either prefixes or regular expressions, that narrow the rule. A value of 0 means the rule matches every path, not that it matches none.
- `injects_credential` is a boolean showing whether the rule adds a managed credential to the requests it allows.